**I thought Claude Cowork ran entirely in the cloud. Why would I need to leave the desktop app running for my folder cleanup job?**

The session does run in the cloud, and it keeps going even when Claude Desktop is closed or your computer is asleep. Your folder, though, lives on your machine. Claude reaches local things through the desktop app, so local file access, browser use, and computer use in Cowork all require the Claude Desktop app for macOS or Windows to be open and connected. For a task that touches none of those, you can close the app. For a folder cleanup, keep it open so Claude can get to the files.